**`CLAUDE_CODE_PROXY_RESOLVES_HOSTS`**

`CLAUDE_CODE_PROXY_RESOLVES_HOSTS` is an opt-in Claude Code environment variable. Setting it to `1` allows the proxy to perform DNS resolution in place of the caller, which suits environments where hostname lookups should be the proxy's job. Placement matters in one situation: if `CLAUDE_CODE_PROVIDER_MANAGED_BY_HOST` is set, as host platforms that embed Claude Code and manage its provider routing do, define this variable in the environment of the process that starts Claude Code.

```bash
export CLAUDE_CODE_PROXY_RESOLVES_HOSTS="1"
claude
```